**A plugin eval case that fails to load for lack of a check**

A case with a prompt but nothing to judge the result won't load in `claude plugin eval`, the Claude Code command for testing plugins. The remedy is to give it one or more pass/fail checks, known as graders. Either add a `graders:` entry to `case.yaml` or create a file under the case's `graders/` folder, named in the form `graders/<name>.md`, such as `graders/criteria.md`.